Before recommending a research tool to faculty, a university librarian wants to know how much literature it can actually reach. A collection of a few thousand papers would not justify the setup.

Scholar Gateway by Wiley, an integration that connects to Claude as a remote connector, makes more than 3 million peer-reviewed journal articles available to Claude. The collection is not fixed: additional collections, databases and new articles are being added all the time. Two conditions belong in her recommendation. Scholar Gateway is in beta and currently provides Wiley content only, with additional publisher sources announced as coming. Access also depends on a Wiley subscription, so existing Wiley journal subscribers need to upgrade after a trial period to allow AI access, and new subscribers need to subscribe, subject to a trial period.